**`guided_sublease_summary` in the Claude Cookbook**

`guided_sublease_summary` is a Python function in the Claude Cookbook guide "Summarization with Claude", published August 7, 2024. It demonstrates domain-specific guided summarization, meaning that the prompt is tailored to one document type. Its signature is `guided_sublease_summary(text, model="claude-sonnet-5-5", max_tokens=8192)`, and its prompt directs Claude to six aspects of a sublease agreement:

```text
1. Parties involved (sublessor, sublessee, original lessor)
2. Property details (address, description, permitted use)
3. Term and rent (start date, end date, monthly rent, security deposit)
4. Responsibilities (utilities, maintenance, repairs)
5. Consent and notices (landlord's consent, notice requirements)
6. Special provisions (furniture, parking, subletting restrictions)
```